Management has just lifted its full-year forecast, and an investment committee member wants to know by how much, how it compares with what other analysts expected, and whether the company can hit it.

The one-page Guidance & Outlook section of the earnings-analysis skill's report template (Anthropic's anthropics/financial-services repository) covers what guidance was provided, if any. It compares that guidance with prior guidance and with Street estimates, meaning outside analysts' forecasts. It also gives the analyst's assessment of achievability and the key assumptions.

Only if guidance was provided, the page includes a table for revenue and EPS, followed by a brief "Our Take":

```
                     New Guidance    Old Guidance    Change    Street
FY2024E Revenue      $XX-XXB         $XX-XXB         Raised    $XX.XB
FY2024E EPS          $X.XX-X.XX      $X.XX-X.XX      Raised    $X.XX

Our Take: [Brief assessment of guidance]
```